**Telling `/add-dir` apart from an SDK directory add**

To run a Claude Code hook only when a person types `/add-dir`, set its matcher to `slash_command`; to run it only when an SDK client sends the `register_repo_root` control request, use `register_repo_root` as the matcher. A single handler can also branch at run time, because those two values arrive in the `source` input field. The absolute path of the new folder comes in `directory`, which a command hook reads from stdin:

```bash
DIR=$(jq -r .directory)
```

Both fields and both matcher values belong to the `DirectoryAdded` event.